**I'm new to the commercial-legal plugin. What goes into a matter.md file?**

Each matter in the plugin's matter-workspace skill (repository anthropics/claude-for-legal) has a `matter.md` file that describes the engagement. The template puts four fields near the top:

```markdown
**Slug:** [slug]
**Opened:** [YYYY-MM-DD]
**Status:** active
**Confidentiality:** [standard / heightened / clean-team]
```

The slug is the matter's short name, and the confidentiality level is one of standard, heightened or clean-team. Six sections follow those fields. Parties lists the client and the counterparty, and after it come Matter type, Key facts, Matter-specific overrides, Related matters and Notes on confidentiality.